Claude Enterprise customers were the group named as having public beta access to Anthropic's codebase-scanning security product when the company promoted a webinar about it. The invitation, on the page titled "Claude Security: Putting Claude to Work for Defenders", offered a demo of how the product takes a team from first scan to merged fix. The product in public beta for those customers was Claude Security.